**My understanding is that the Chrome Origin Trials route to SharedArrayBuffer is only for testing a Zoom web app, not for shipping it. True?**

True. The Meeting SDK Web reference in the partner-built Zoom plugin, in Anthropic's knowledge-work-plugins repository, marks Chrome Origin Trials as temporary and for testing only. It warns that the trial must be renewed every 3 months and will be deprecated. Its advantage is quick testing of SharedArrayBuffer, the shared-memory web API, without server changes. Register at Chrome Origin Trials (https://developer.chrome.com/origintrials/#/trials/active), then add a meta tag with your token to the page:

```html
<meta http-equiv="origin-trial" content="YOUR_TOKEN_HERE" />
```